Sachin Malhotra, writing on September 14, 2026 about scaling Anthropic's test impact analysis service (the system that chooses which tests run on a change), considered what he would do differently if sent back to October 2025. His first change would be to account for the AI exponential. In his account, continuous integration (CI) jobs increase exponentially as two things happen: the average number of agents per engineer rises, and accelerated approval of pull requests becomes more sophisticated.